**In the email-agent demo, can a listener run on a timer instead of waiting for mail?**

Yes. In the email-agent demo from the anthropics/claude-agent-sdk-demos repository, a listener is a TypeScript file that exports a `config` and an async `handler`. Set `event: "scheduled_time"` in the config and the listener fires at specified times, based on cron.

The handler's first argument differs from the mail events. It receives `{ timestamp: Date, cron?: string }` rather than an `Email` object, so there is no `from` or `subject` to read. The second argument is still the `ListenerContext`, which offers `notify` and the email actions.

```typescript
export const config: ListenerConfig = {
  id: "daily_summary",
  name: "Daily Morning Summary",
  enabled: true,
  event: "scheduled_time"
};
```

The `cron` field in the handler's data is optional, while `timestamp` is required.